Ten materials is the threshold during setup of Claude's legal-clinic plugin for law school clinics. Below it the skills keep working, but less precisely: client letters from `/client-letter` follow generic templates, `/draft` relies on state defaults in place of local formatting, and `/ramp` onboarding explains commands without the clinic's own procedures. The suggested remedy is to gather more exemplars and run setup again:

```
/legal-clinic:cold-start-interview --redo
```

The `cold-start-interview` skill in anthropics/claude-for-legal records this warning as a `> LIMITED DATA` note placed beneath the written-on date at the top of CLAUDE.md.